**What `drop_block_probe.py` reads from a capture**

`drop_block_probe.py` is the probe that replays captured conversations against the first-party Claude API to test preserved thinking, the `thinking` block signature check on models such as Claude Fable 5.1. From a capture it reads the request body and the `anthropic-beta` header and nothing else, and it warns when a capture carries a credential. Captures should therefore hold only those two items, never `x-api-key` or `Authorization`. The probe itself authenticates with `ANTHROPIC_API_KEY` or `ANTHROPIC_AUTH_TOKEN`.